**I'm new to sales ops. Could ZoomInfo in Claude help me find more companies like our top customers, and can I keep the results somewhere afterward?**

It can do both. The ZoomInfo connector for Claude finds lookalikes of a user's best customers, and any result set can be saved as an audience in ZoomInfo for activation. ZoomInfo's listing in the Claude marketplace also describes ML-ranked contact recommendations, meaning suggested contacts ordered by machine learning. Those recommendations are tuned to one of three sales motions: prospecting, deal acceleration or renewal. A sales ops analyst might therefore look for lookalikes of the best customers, ask for contact recommendations suited to prospecting, and save the resulting set as a ZoomInfo audience.